DeepResearch Bench II (Li et al., 2026) is a deep-research benchmark of 132 tasks spread over 22 domains, graded against binary rubrics derived from experts. For its Claude Platform cost-optimization measurements, Anthropic took a 50-task subset drawn from all of the benchmark's themes, with half the tasks in English and half in Chinese. Each setting, meaning a model at a given effort level, ran on the Messages API with adaptive thinking. A setting was run 3 times, and each run made one attempt per task.